Deployment patterns for Claude Managed Agents self-hosted sandboxes (beta) describe how you run the worker, the process on your infrastructure that claims sessions from a `self_hosted` environment's queue and executes their tool calls. Several are supported. You can run an always-on worker, you can trigger workers from webhooks, or you can run one sandbox per session. A session created while no worker is connected stays queued rather than failing.